A systems administrator rolled the sandbox out to a lab of Windows machines from a service account. Now staff report that sandboxed commands cannot find the tools installed in their profiles.

Anthropic Sandbox Runtime (srt), in alpha on Windows, applies its profile read grant, which makes a user's tool directories readable to the sandbox, only when the installing process runs as the person using the session it is in. No grant is applied when the install runs as another account on someone's desktop (an administrator's elevated prompt, `runas`), as a service account, or where the session's owner cannot be determined. The install result says why in `profileGrant.reason`.

Each person then runs the install as themselves, or calls `grantWindowsProfileRead({ srtWin })`, or uses its command-line form:

```
srt-win profile grant
```